**Keeping a record of documents that turned out not to matter**

A document that shows nothing significant still leaves a trace in the investigation files: one line of description in `documents-reviewed.yaml`, under the label `reviewed-nothing-significant`. A document that triggers at least one pull criterion takes the other path, receiving the label `surfaced` and becoming an entry in the log. No reviewed document goes without one label or the other. This two-way scheme comes from the internal-investigation skill in the employment-legal plugin of Anthropic's claude-for-legal repository.